**Display name of a published Claude directory connector**

The display name of a connector in the Claude directory is an editable field on the listing's submission detail page, in the dashboard at claude.ai/directory/manage. It comes with a warning once the remote MCP server is published: changing the name affects the people who already use the server, and the change requires re-review. The URL slug is a separate field and stays permanent after publication.